"How do I actually ask for the summary, and what comes back?" That was the question from Wen, a backend engineer at a property management firm, whose tenant-support chat on the Claude API had collected a long thread about one leaking ceiling.

The answer is on-demand compaction, a beta feature on select models on the Claude API, announced September 14, 2026 and used with the `compact-2026-09-04` header. Wen's application sends the messages it wants condensed together with the `compaction` parameter, which sits at the top level of the request. In response, the API returns a signed compaction block. That block summarizes the messages the application sent, so the summary of the ceiling thread covers whichever messages Wen included in the request. Her code chooses when to make the call and does not have to wait for the conversation to hit a limit.